Mei, a data analyst on a Windows laptop, installed Git into a custom folder on her second drive and never added it to her PATH. She wants Claude Code to use that copy of Git Bash.

The Windows-only variable `CLAUDE_CODE_GIT_BASH_PATH` gives Claude Code the path to the Git Bash executable, `bash.exe`. In PowerShell:

```powershell
$env:CLAUDE_CODE_GIT_BASH_PATH = "D:\Tools\Git\bin\bash.exe"
claude
```

Claude Code v2.1.219 and later check the value. When the path doesn't exist, or the file is named something other than `bash.exe`, `sh.exe`, `bash` or `sh`, Claude Code ignores the variable and auto-detects Git Bash as though nothing were set. It logs a warning in that case, which Mei can see by starting Claude Code with `--debug` if she suspects a typo in the path.